**Questions and answers on Claude Models on Google Cloud (Anthropic managed)**

*Has the offering been released?*
Yes. Anthropic posted a changelog entry on claude.com stating that Claude Models on Google Cloud (Anthropic managed) "is now available."

*Who runs the API, Anthropic or Google Cloud?*
Anthropic runs it. The company describes the offering as "the Claude API, run by Anthropic and reached through your Google Cloud project." The customer's Google Cloud project is the route to the API, while operation of the API stays with Anthropic.

*Our company already has an Anthropic organization. Will the Google Cloud project use it?*
No. When a customer subscribes to the offering's listing on Google Cloud Marketplace, the service that handles its billing, a separate Anthropic organization is created for the project. That organization is distinct from any the company set up earlier. As an example, a company with one Anthropic organization that subscribes for a Google Cloud project then has its original organization and a second one for that project.

*Does a discount change what a customer should do first?*
It does. Anthropic's advice is worded this way: "If you have a discount, talk to your account representative before you start." The advice applies to customers who hold a discount, and the time to act on it is before starting.